One extra expense line was added to a script-generated financial workbook, and now a ratio is wrong although Excel shows no error. The associate who inherited the script finds formulas that count a fixed number of lines up from the current position. Anthropic's datapack-builder skill, in the investment-banking plugin of the financial-services repository, names this as a common mistake and shows two wrong forms, fragile offsets and magic numbers:

```python
formula = f"=B{row-15}/B{row-19}"
formula = f"=B{current_row-10}*C{current_row-20}"
```

The skill gives three reasons for avoiding them. They break silently when rows are added or removed. Their correctness is impossible to verify by reading the code, since nothing says what `row-15` or `row-19` refers to. They also make the delivered Excel file very hard to debug. The pattern that the skill recommends is to store row numbers as data is written, as in `revenue_row = row`, and reference those variables.